# How to exclude Claude Desktop on third-party (3P) from Windows Error Reporting

If Claude Desktop on third-party (3P) hangs or crashes on Windows, Windows Error Reporting can dump the app's memory, and that dump can hold conversation text or a credential. Where Windows sends optional diagnostic data, it can upload the dump to Microsoft. Turning off Claude Desktop's telemetry does not prevent the upload.

**1. Set the exclusion value.** Open an elevated PowerShell window and run:

```powershell
reg add "HKLM\SOFTWARE\Microsoft\Windows\Windows Error Reporting\ExcludedApplications" /v claude.exe /t REG_DWORD /d 1 /f /reg:64
```

The expected output is `The operation completed successfully.` A device management tool can write the same value instead, as long as it targets the 64-bit registry view.

**2. Set the value even if the app might write it.** Claude Desktop can create the `claude.exe` value itself under `HKCU`, and under `HKLM` with the `.msix` package. Setting it yourself is the way to be sure that a device has it. A value that the app writes comes back after deletion, the next time the app or its Windows service starts. An uninstall does not remove the values.

**3. Check the two gaps.** Helper programs with other file names are outside the exclusion. If you have set up the `LocalDumps` registry key, Windows continues to save crash dumps in the folder that the key names.

**4. Remove older dumps.** Windows can still hold earlier dumps, for example in `%ProgramData%\Microsoft\Windows\WER\ReportQueue`. Delete the subfolders there whose names contain `Claude` or `claude.exe`.